**Old habit: when the Claude API's error says "enable thinking", I reach for `"type": "enabled"`. Is that what it wants?**

Not in the errors about turning thinking off. There, "enable thinking" means adaptive thinking, and a request can get it in either of two ways. The explicit way is to send:

```json
"thinking": {"type": "adaptive"}
```

The other way is to leave the `thinking` field out altogether. You'll meet the phrase in 400 `invalid_request_error` messages such as the one for `xhigh` or `max` effort with thinking off on Claude Opus 5, Claude Sonnet 5.5 or Claude Haiku 5.5, and the one for changing effort mid-conversation while thinking is off.